An auto-repair shop's assistant has several custom tools, and its developer cannot predict which ones will deliver their arguments piece by piece and which will hold each value back. On the Claude API, with streaming enabled, the optional `eager_input_streaming` field on each user-defined tool decides this:

- `true` gives fine-grained tool streaming: input arrives as Claude generates it, without buffering or JSON validation.
- An explicit `false` gives buffered streaming: the API buffers and validates each parameter value first. This holds even when the request sends the beta header below.
- Unset gives buffered streaming, unless the request sends the `fine-grained-tool-streaming-2025-05-14` beta header, which turns fine-grained streaming on for tools with the field unset.

The developer can set `true` on `write_repair_explanation` and `false` on `order_part`, and each tool then behaves the same whether or not the header is present.